**In my error handler I catch 403 for "you're not allowed to use this model" on Claude Models on Google Cloud (Anthropic managed). Right status?**

You need a different status for that case. When a request names a model that your Anthropic organization doesn't have access to, Claude Models on Google Cloud (Anthropic managed) responds with HTTP 404 and the error type `not_found_error`. A perfectly valid ID, such as the limited availability `claude-mythos-5-1` for Claude Mythos 5.1, can produce it if your organization lacks access.

HTTP 403 signals something else. Google Cloud's gateway at `claude.googleapis.com` returns it when the caller lacks the IAM permission that the request needs. Keep two branches: on 403, examine the caller's IAM roles on the project, and on 404 `not_found_error`, examine whether the organization can use that model.